With dynamic filtering, the web fetch tool lets Claude write and run code that keeps the relevant parts of fetched content and discards the rest before anything enters the context window, which lowers token consumption. It needs `web_fetch_20260209` or a later version, and a Claude 4.6 or later model or Claude Mythos Preview. Because of this filtering, those versions are by default not eligible for Legacy ZDR or EFS ZDR (Zero Data Retention). A Python SDK tool entry for the earliest such version:

```python
tools=[{"type": "web_fetch_20260209", "name": "web_fetch"}]
```